The Synapse.org connector for Claude offers search along with retrieval of data and metadata. What a person can reach through it is set by the access controls defined for each Synapse project. Some data on Synapse are publicly available. Other data require approval from Synapse's governance team, and that approval has to come before access is possible.